"Corroborate," "perspective" and "contextualize" are examples of the disciplinary vocabulary stressed in a middle school social studies lesson. At this level students handle letters, speeches, political cartoons and data as more complex primary sources, doing basic sourcing without help. They get background through lecture notes or assigned reading that they read and annotate independently, and they respond to analysis questions in writing. Anthropic's agent skill `k12-lesson-plan-creation`, found in the anthropics/k12-teacher-skills GitHub repository, sets these expectations for grades 6–8.